Before agreeing to a meeting, a school network director wants to know who is behind the phone-based tutor a colleague recommended: where the group came from and how much experience it has inside real schools. The tutor, Rori, comes from Rising Academies, which was founded in Sierra Leone in 2014. Its aim is to improve learning outcomes in the places that need it most, using a blend of high-tech and low-tech learning solutions. When Anthropic published its case study on the organization's use of Claude, Rising Academies was working with 1,000 schools across Africa and supporting more than 300,000 students through its programs. That total covers all its programs; its Claude-based tools had reached over 150,000 students.